A service that is already connected in Claude Tag can hold another key or account for Claude alongside the first one. The extra credential doesn't apply anywhere in Slack when it is saved, unlike the first credential added from the **Claude's connectors** tab, which is on in every workspace and channel. An admin turns it on by picking places under **Assign access**. To create it, open the connector's page, open the **⋮** menu at the top, and select **Add credential**.